# Support playbook: internal tickets about end-customer ZDR on Claude Platform

Use these replies for colleagues' tickets about end customers, the companies to which we offer zero data retention (ZDR) on covered Claude models. A "mark" is the `efs_edc_20261119` entry on a customer's user profile that records eligibility. The "list" is Anthropic's versioned eligibility list.

**Ticket: "A customer we serve with ZDR is missing from the latest list."**
They stay eligible if they were eligible when we first served them with ZDR, unless Anthropic tells us otherwise. For Claude Opus 5.6, check a different moment: they must be eligible when we first serve them with ZDR on or after February 1, 2027.

**Ticket: "The list version on an existing mark was retired. Should we resend it?"**
No. Neither a new version nor a retired one alters marks we've already made. The newly downloaded file is for end customers who don't have a mark yet.

**Ticket: "I cleared the mark, so ZDR is off for this customer, right?"**
It isn't. ZDR ends when we stop sending that customer's requests with ZDR, and removing the mark doesn't do that for us. Change how their requests are sent now, and next time do that before touching the mark.

**Ticket: "We've stopped ZDR requests for a customer. Remove the mark too?"**
Check one thing first: whether they have Enterprise Frontier Safeguards through us. Remove the mark only if they don't.